**`error_max_structured_output_retries` (Claude Agent SDK)**

`error_max_structured_output_retries` is a value of the `subtype` field on a Claude Agent SDK result message. It means that no valid structured output remained after multiple attempts in a run that requested JSON matching a schema via `outputFormat` (TypeScript) or `output_format` (Python). The subtype has two possible causes. One is validation failures, where the agent's JSON did not match the schema. The other is a model-fallback retraction, where a completed output was withdrawn and no retry succeeded. The result's `errors` list shows which cause applied.